A pull request's author usually counts as one approval in Claude Approvals, but the check's summary sometimes says otherwise. In that case an author with write access can comment an approval on their own pull request. Taking it back requires deleting or editing each such comment, and because edited comments are not treated as approvals, re-approving calls for a fresh comment. The text of that comment, and its only text, is:

```
@claude approve
```